**Forum reply: "Can my back end just sign its own JWT for Claude Platform OAuth?"**

> I've used `private_key_jwt` before. I planned to mint the client assertion in my service with a shared `HS256` key. Will `auth.claude.com` take it?

No, for two separate reasons.

First, Claude Platform OAuth uses a variation of that RFC 7523 method in which issuing and signing belong to your identity provider. Your service obtains the JWT from the provider and forwards it as `client_assertion`. On arrival, `auth.claude.com` checks it with the keys registered for that issuer and compares it with your app's settings.

Second, `HS256` isn't permitted, and neither are `HS384`, `HS512` or `none`. Configure the provider for one of nine algorithms, the same nine that the Workload Identity Federation reference lists:

| Prefix | Accepted values |
| --- | --- |
| RS | `RS256`, `RS384`, `RS512` |
| ES | `ES256`, `ES384`, `ES512` |
| PS | `PS256`, `PS384`, `PS512` |

Since the provider does the signing, think about which of its JWTs count as your app. The `sub` claim is your back end's subject, for example `workload:prod:claude-integration-backend`, and it has to fit the subject pattern when your app's settings define one. Every JWT from that provider that fits the pattern and the claim conditions is accepted. If the provider also serves other workloads, narrow those settings in your app's client authentication setup.

Before you commit to a design, note that this is a Beta Service. It is prerelease software under your agreement with Anthropic (the Commercial Terms of Service, for instance) and the Service Specific Terms. It might not suit production use, and its endpoints, parameters and behavior can change during the beta.